A new IT administrator at an insurance firm on the Enterprise plan has been asked to change how Claude behaves in one Slack channel, #claims-intake, and can't find where that channel is configured.

In the admin settings for Claude Tag, which runs `@Claude` in Slack, every workspace and every channel has a page of its own. To open it, the administrator goes to `claude.ai/admin-settings/claude-tag`, opens the **Channels** tab under **Claude's access**, and selects the workspace or channel. Searching by name finds a channel. The page has two controls: an enable switch that turns Claude on or off there, and a **Claude Tag version** setting.

An administrator on the Team plan normally won't see those two controls, because a single switch on the **Slack** page replaces them.